**Five situations and the Claude image source that fits each**

On the Claude API, a picture goes to the vision feature inside an `image` content block whose `source` takes one of three forms: base64 (encoded data in the request body), a URL (a link to a hosted image), or a `file_id` (the identifier that the Files API returns after an upload).

*A museum app asks about artwork photos on its public website.* The images are hosted online, so a URL source references them where they are.

*A script holds a freshly rendered diagram and has one question about it.* Base64 embeds the diagram directly in the request.

*A brand checker compares each new draft with the same reference logo.* The logo is used repeatedly, which is the case the Files API is recommended for. One upload yields a `file_id`, later messages cite it, the image data is not resent, and encoding overhead is avoided.

*An agent collects map tiles over many steps.* Each request in an agentic workflow or multi-turn conversation resends the entire history. With base64, that history includes all bytes of every earlier tile, which can significantly raise request size and latency. References by `file_id` hold the payload down no matter how many tiles have accumulated.

*Any of these runs on Amazon Bedrock or Claude Models on Google Cloud (Google managed).* The choice disappears. Only base64-encoded sources are available there, so the brand checker and the map agent cannot use `file_id`, and the museum app cannot use URLs.